Before letting his team install add-ons, an engineering manager at a small game studio likes to know who is behind them. A developer has asked for a plugin that makes Claude explain codebase patterns as it works, and the manager wants to find its listing and see whether its maker is known.

The plugin is Explanatory Output Style, and the Claude marketplace lists it under two categories, Engineering and Code. Its developer tier is shown as Verified. In the marketplace's wording, "Verified plugins come from developers whose identity Anthropic has verified." The label is a statement about the developer's identity, so it answers his question about whether the maker is known to Anthropic. He can confirm it by checking the Developer tier field on the Explanatory Output Style listing.